The Usage and Cost Analytics API is the Claude Platform interface for tracking usage and costs by workspace. A workspace is a division of an organization that separates projects, environments or teams while billing stays centralized. Monitoring workspace-level consumption through this API is a recommended practice for running workspaces. The API reports the default workspace, which every organization has, under that workspace's own ID, a value with the `wrkspc_` prefix like any other workspace ID.